A library's catalog agent, written in Python, calls a separately run MCP server. Each lookup returns a JSON record of the book along with a sentence such as "Two copies are on hold," and the maintainer finds that the sentence isn't among what Claude receives. The Python Claude Agent SDK behaves this way when a server returns `structuredContent`, the optional JSON object that sits apart from a tool result's `content` array. If a successful call returns a non-empty `structuredContent` object, Claude receives that JSON in place of any text blocks in `content`.

The rule covers a standalone MCP server, and equally an in-process `mcp.server.Server` object passed in an `McpSdkServerConfig`, which requires Python Agent SDK 0.2.140 or later. The maintainer's fix is to add the hold count as a field in the `structuredContent` object, so that Claude gets it with the rest of the record.